**Letting Claude call external services**

Some applications need Claude to do more than answer from the text in a prompt, such as calling an outside service or another API. On Claude Platform, the developer meets that need by giving Claude tools, and does so without leaving the Messages API. The name of this feature is tool use.